`sensitivityLabels` is a field on a Microsoft 365 entry of `managedMcpServers`, the Claude Desktop key for managed MCP servers. It was documented in v5.11492.0 (2026-11-12). The field takes a list of Purview labels and blocks content carrying them: Outlook email, plus Word, Excel, PowerPoint, PDF and MP4 files in OneDrive and SharePoint. Devices had to be updated first, because versions before 5.1231.0 block only files, or nothing at all.